An infrastructure administrator routes his company's third-party (3P) Claude Desktop deployment through a gateway, and the app discovers the available models from the gateway's `/v1/models` endpoint. Developers with very large codebases ask for the million-token context choice in the model picker. He is about to write model entries by hand to offer it.

That step is not needed from Claude Desktop v1.24012.0 (2026-07-21). The release added the 1M context option in the model picker for gateway-discovered models in 3P deployments, without requiring an `inferenceModels` entry. There is one condition: the model must report the capability in `/v1/models`. If the option is missing for a discovered model on that version or later, he should check whether the gateway's `/v1/models` response reports the capability for that model.